Sam, the office manager at a plumbing firm, has sorted eight recurring chores by how suitable they are for AI. Five look promising, and he is inclined to automate them all at once.

The prioritizing step of the "Mapping automation opportunities" exercise in Claude Academy's AI Fluency for Small Businesses course narrows the field to one. The learner chooses a single task from the "AI can handle" or "AI can assist" categories, the one that would save the most time if automated, and writes a brief sentence on why it is the top priority. The course names three considerations: time saved, frequency, and how straightforward the automation would be. Sam might write, "Answering questions about our service offerings comes first because it happens daily, takes real time and follows a documented list."